**Q: My understanding is that in the Claude Code Migration Kit, the agents translating code don't get to decide things like ownership or nullability themselves. Correct?**

Correct. Section 5 of the kit's `RULEBOOK.md` template, titled "The gap inventory," says decisions about the migration's gap are "not made by implementers." The gap is a placeholder you fill in for your own language pair; the template suggests lifetimes, ownership and nullability as examples. Instead of deciding, an implementer looks the answer up in `migration/inventory.tsv`, a file that holds one row per site. For instance, if the gap in your migration were nullability, an agent translating a given site would find that site's row in the inventory and apply the decision recorded there rather than choosing on its own.